Most activity from before an organization first switched on Anthropic's Compliance API never enters the Activity Feed event log, since nothing is backfilled and recording starts at enablement. One category can still carry earlier dates. In organizations enrolled in the feature, these events are recorded whether the Compliance API is on or off, and they are the Access Transparency events.